Porting a Python prototype into a rail operator's Java HR backend, an engineer finds that the field names he copied over don't compile. A sister team faces the same job in C#.

Enrollments from the Admin API's Claude Academy endpoint (each is one member's record in one course) use different spellings depending on the SDK:

| JSON field | C# and Go | Java | PHP |
|---|---|---|---|
| `updated_at` | `UpdatedAt` | `updatedAt()` | `updatedAt` |
| `badge_issued_at` | `BadgeIssuedAt` | `badgeIssuedAt()` | `badgeIssuedAt` |

The enrollment's `id` is `ID` in C# and Go, and `id()` in Java.

His Java service therefore calls `updatedAt()` to track the latest change it has read, `badgeIssuedAt()` to see whether and when a badge was issued, and `id()` to match records between runs. Both teams need the latest SDK and an Enterprise Admin API key with the `read:academy` scope. The endpoint is restricted to Claude Enterprise organizations without HIPAA readiness enabled.